Tomasz has just become the admin of his company's work platform. He knows exactly how the hiring pipeline should run, but he has never set one up in the tool, and he would prefer to explain it to an AI assistant and have it built.

His company uses Fibery, a modular work platform, and the Claude marketplace lists a Fibery plugin at claude.com/marketplace/plugins/fibery-connector. According to the listing, the plugin does two things: it connects Claude to the user's Fibery workspace, and it teaches Claude how to build in Fibery. The connection gives Claude the workspace to work in, and the teaching supplies the know-how Tomasz lacks. He uses the listing's "Add to Claude" link, then describes his process. The listing says any process, from roadmaps and CRM to hiring and OKRs, can be described and set up in Fibery.